Adding one OpenTelemetry setting for a Claude API call can remove the others if the override is written as a fresh dict. Take an Anthropic Python SDK client built with a `tracer_provider` and a `traces` setting: overriding it with just `{"conversation_id": "conv_42"}` discards both. The safe form begins with what the client already has.

```python
scoped = client.with_options(
    open_telemetry={**client.open_telemetry, "conversation_id": "conv_42"}
)
```

The cause is the replace-not-merge rule of `with_options()`, which swaps in the whole `open_telemetry` option you supply.